**One session, five events: what your integration observes**

Follow a single user-owned Cowork session in the cloud as it changes. The observer is an integration that polls the Compliance API remote session list (`GET /v1/compliance/apps/sessions/remote`) with `order_by=updated_at` and reads the Activity Feed. These endpoints are for Claude Enterprise organizations, and coverage of some products is in beta.

**The user sends a prompt.** This is transcript activity, which is what `updated_at` tracks, so a poll normally returns the session. Rarely, the time is recorded late or not at all, and the poll misses it silently.

**The next poll returns it again.** The integration keeps the latest entry for that `id` and fetches the transcript again, even though `updated_at` looks the same. Messages are deduplicated on their `id`.

**The user edits a tag, such as the cost code.** The poll can miss this. The feed records `ccr_session_tags_updated`, listing the changed tag keys by ID without their text or values. Had this been a session that a chat continues in, the activity would be `claude_chat_tags_updated`.

**The session moves into a project.** No `ccr_session_tags_updated` activity is recorded for the move. `tags` can now read `{}`, the same value that an untagged session has, and one that a customer-managed encryption key or an ineligible organization can also produce. The list endpoint shows project membership, while the transcript response always reports `claude_project_id` as `null`.

**The status changes to `archived`.** `updated_at` stays put, as it does for a deletion, so the poll reports nothing.

Because polling has these blind spots, the integration also lists every session in the default order periodically. Fetching a transcript works regardless of the recorded activity time.